A grant-finder for community theaters runs as an agent in Claude Managed Agents, on Claude Opus 4.8 with `speed: "fast"`. Its maintainer plans a tiny update that mentions only the model name and expects the rest of the model settings to carry over and the change to take effect at once.

Neither expectation is safe. Fast mode was removed for Claude Opus 4.8 on November 30, 2026, so each agent setting `speed: "fast"` on that model needed an update. To stay on the model, the update sends a `model` object that leaves out `speed` and repeats the settings to keep. The maintainer should list those settings before writing the request.

The update creates a new agent version. To use that version, the maintainer makes the same changes that apply when a model is retired.